A nightly job at a real-estate site writes listing summaries through the Claude API using an Anthropic SDK. Some nights a few calls fail because of too many requests or a server-side error, so the developer starts writing her own loop to sleep and resend.

The Anthropic SDKs already do this. They automatically retry 429 responses (rate limits) and 5xx responses (such as 500 `api_error` and 529 `overloaded_error`) with exponential backoff. The default is `max_retries=2`. If the job needs different retry behavior, such as more attempts, she customizes it by setting `max_retries`.

One kind of 429 won't clear this way. When the organization reaches its usage tier's monthly spend cap, the response has no `retry-after` header, and retries fail until access resumes.